**The "technical" route prompt in "Basic workflows"**

The "technical" route is the engineering path in the support ticket routing example of the Claude Cookbook recipe "Basic workflows" (December 19, 2024), a Python sample that is not production code. Routing selects one specialized prompt per ticket, and this one opens with "You are a technical support engineer." Guidelines 2 through 5 and the style line read:

```
2. List exact steps to resolve the issue
3. Include system requirements if relevant
4. Provide workarounds for common problems
5. End with escalation path if needed

Use clear, numbered steps and technical details.
```

System requirements and the escalation path are both conditional items.